**Get Service Account: example response fields**

Get Service Account, the beta Claude API endpoint `GET /v1/organizations/service_accounts/{service_account_id}`, has an example 200 response with eleven fields. They are `id`, `archived_at`, `archived_by_actor_id`, `created_at`, `created_by_actor_id`, `description`, `name`, `organization_role`, `type`, `updated_at` and `updated_by_actor_id`. Together they form the example `BetaServiceAccount` object, the representation of a service account, which is a named non-human identity within the caller's organization.